Set Workspace Rate Limits is a Claude API endpoint, called as `POST /v1/organizations/workspaces/{workspace_id}/rate_limits/{rate_limit_id}`. It sets or clears rate-limit overrides for one rate-limit group in a workspace. An override is a value that the workspace holds for a given limiter type, such as `requests_per_minute`. Each request targets a single group, and its body lists which limiter types receive a new override and which have their override cleared.